Suppose the main connection string of a self-hosted Claude Managed Agents server, `store.database_url` with `store.backend: postgres`, points at a connection pooler running in transaction mode. Two connections inherit that string by default and can't be carried by such a pooler: the one that listens for notifications and the one opened by the `migrate` command. Both need a string that avoids the transaction-mode pooler. Put the first in `store.listen_database_url` (`CMA_STORE__LISTEN_DATABASE_URL`) and the second in `store.migrate_database_url` (`CMA_STORE__MIGRATE_DATABASE_URL`).